**Live typing stopped working after an update**

Elena revived a 2024 side project, a story generator that prints Claude's reply as it arrives. After she updated the Anthropic Python SDK from 0.26.0, the live output code no longer ran. It was built on the `event_handler` streaming API.

Two releases on the same day explain it. Version 0.27.0 (2024-05-30) refactored message streaming and tool streaming to an event iterator structure, in which code iterates over the events of a stream. Version 0.28.0 (2024-05-30) then removed the old `event_handler` API as a breaking change.

From 0.28.0 on, Elena has to rewrite her output code to iterate over stream events. If she later streams through beta messages, she should note that streaming helpers for beta messages were added in version 0.43.0 (2025-01-14).